A denied tool call in a remote session does not always mean someone said no. The request may have gone unanswered in time (`expired`), found nobody to ask (`no_user_present`), or failed to be shown or answered (`error`). A rule or setting may have refused it (`policy`), the turn may have been stopped (`stopped`), or the cause may be something else (`other`). Anthropic's Compliance API puts this in the `reason` field of the `permission_response` Control block in remote session messages, leaving it null for allows and unknown causes.